**Q: My added GPL v3 terms live in their own separate license document, so I assume the source files themselves need no mention of them. True?**

Not true. Section 7 of the GNU GPL v3.0, reproduced in the anthropics/skills repository's THIRD_PARTY_NOTICES.md for FFmpeg 7.0.2, says that anyone adding terms to a covered work under that section must place, in the relevant source files, a statement of the additional terms that apply to those files, or a notice indicating where to find them. A notice pointing to your separate document would meet this. Additional terms, permissive or non-permissive, may be written as a separate license or stated as exceptions, and the requirement applies either way.